**Some `thinking` blocks in Claude's tool-use turns have an empty `thinking` field. Surely those are safe to drop when I send the turn back?**

Keep them. With tool use on the Claude API, pass back every `thinking` and `redacted_thinking` block from the assistant turn exactly as you received it, and that rule explicitly covers blocks whose `thinking` field is empty.

Type filters deserve a look as well. If your application selects content blocks by type before resending, the filter must let through both `thinking` and `redacted_thinking`; one that lists only `thinking` silently loses the other.

When the thinking blocks you send don't match what the API returned, the request can get a 400 `invalid_request_error` saying that these blocks in the latest assistant message cannot be modified.